**`budget_tokens` in manual extended thinking**

`budget_tokens` controls how many tokens Claude can spend on reasoning when extended thinking is configured manually, as it is on Claude Haiku 4.5, Claude Sonnet 4.5, Claude Opus 4.5 and earlier models. The minimum is 1024 tokens. Complex problems may need more, and evaluations should determine the right budget for a given use case. In Python on Amazon Bedrock:

```python
additional_model_fields["thinking"] = {
    "type": "enabled",
    "budget_tokens": thinking_budget
}
```